A developer at a furniture retailer runs a returns agent on Claude Managed Agents. When a customer complains, she pastes request IDs into a spreadsheet to work out which calls belonged to that conversation.

OpenTelemetry tracing in the Claude Python SDK removes that chore. A span is one timed step with attributes, and the `anthropic.sessions.create` span carries `anthropic.session.id`, `gen_ai.agent.id`, `gen_ai.agent.name`, `gen_ai.request.model` and `anthropic.session.environment.id`. Every later span for the session, whether the SDK or the Claude API emitted it, repeats the same `anthropic.session.id`. Grouping by that attribute in her observability backend shows one session across requests and traces.

Her own handler spans appear in that query once she tags them. Here `span` is her handler's span and `session` is the object returned by `client.beta.sessions.create`:

```python
span.set_attribute("anthropic.session.id", session.id)
```

SDK and API tracing are both in beta, so span names and attributes can change between versions.